**How far the EFS verifier can write or delete**

Probe objects under `verify/*` and `safeguards-data/verify/*` are all that the checking role may write or delete in a customer's Amazon S3 bucket for Enterprise Frontier Safeguards (EFS). Inside those two prefixes it has `s3:PutObject`, `s3:GetObject`, `s3:GetObjectVersion`, `s3:DeleteObject` and `s3:DeleteObjectVersion`, and it can list versions. It may also read how the bucket is configured. The role in question is the verify role, used for "Test setup" and the checks afterward, under the policy `anthropic-verify`. The published Terraform showing this is review-only, and the customer runs just the file from the **Connect storage** dialog box.